"Service Provider" and "Email" are the two choices an admin selects while configuring SAML for Claude in OneLogin. Service Provider is the value for the SAML initiator setting, and Email is the value for the SAML nameID format setting. An organization setting up OneLogin single sign-on for Claude uses these same two values whether it is on a Team plan, on an Enterprise plan, or is a Console organization with a parent organization.